**I'm new to running Claude Code in pipelines. What's a sensible first job to give it?**

Begin with read-only judgment steps, where Claude Code reads something and reports on it. Using `claude -p` in a pipeline job, it can triage a failed build, summarize a flaky test or draft the changelog. This example step runs on failure and appends the result to `triage.md`:

```yaml
- name: Triage failed build
  if: failure()
  run: >
    claude -p "Read the build log at out/build.log. Identify the most
    likely cause, say whether the failure looks flaky or real, and write a
    three-line summary for the PR thread." >> triage.md
```

In the AI-native SDLC playbook, the platform engineer sets these steps up first, and write steps follow later behind the existing gates.